Sometimes a person wants to unload their thoughts as fast as they can, or to think a problem through aloud the way they would with a colleague. Both cases are a good fit for speaking to Claude in place of typing. The Claude feature for this is dictation, and the lesson "Try speaking out loud" in the Claude Academy course AI Fluency for Scientists (beta) has learners practice it.